Three harmless-looking commits land in a concert-ticketing support bot: one sorts the tool list differently, one inserts the current time into the system prompt, and one corrects typos in earlier customer messages before resending them. Cache reads then vanish, and nobody knows which commit is responsible. A reordered tool, an interpolated timestamp and an edited earlier message can each silently invalidate the Claude prompt cache, which needs the prompt's beginning to match a recent request byte for byte.

Cache diagnostics narrows the search. With `diagnostics.previous_message_id` set to the previous response's `id` (`null` on the first turn), the API compares consecutive requests and says whether they diverged in the model, the system prompt, the tools or the message history. It describes the first point of divergence, which gives the team a root cause to fix. It is stable on the Claude API and Claude Models on Google Cloud (Anthropic managed), on supported models such as `claude-haiku-5-5`.